A solar-panel installer gets inquiry emails from homeowners, and its Java backend stores a long JSON schema as a string constant that drifts away from the class it describes. JSON outputs, one of the two structured outputs features on Claude Platform, make Claude's reply follow a schema, and the Claude Java SDK can build that schema from the class itself.

```java
StructuredMessageCreateParams<ContactInfo> params = MessageCreateParams.builder()
    .model(Model.CLAUDE_OPUS_5_6)
    .maxTokens(1024)
    .addUserMessage("Extract the key information from this email: ...")
    .outputConfig(ContactInfo.class)
    .build();
```

Passing `ContactInfo.class` to `outputConfig()` changes what the builder produces: the result is a `StructuredMessageCreateParams<ContactInfo>`. The SDK derives the JSON schema from the class and validates it locally. It does not transform the schema, so a constraint that the API does not support is rejected during that local check.